**From what I remember, a new user message only drops the most recent thinking block, and the ones before tool calls are safe. Is that how Claude Haiku 4.5 works?**

It isn't. By default, Claude Haiku 4.5 removes every earlier thinking block when a user message that isn't a tool result arrives. The block written before the final answer goes, and so does each block written before a `tool_use` call.

This matters for prompt caching, because the messages cache misses from the first removed block rather than the last. Interleaved thinking, which puts blocks between tool calls, can therefore invalidate more of the cache. Claude Sonnet 4.5, Claude Opus 4.1, Claude Opus 4, and Claude Sonnet 4 behave alike on platforms that still serve them, and thinking block clearing can change the default.